Fetching the following page of members' personal preferences from the Claude Compliance API means sending back the token that the last response supplied in `next_page`. Code that decodes this token or reads meaning into it can break, as its format may change with no notice, so it is handled as an opaque string. The token goes in the `page` query parameter of the beta endpoint `GET /v1/compliance/organizations/{org_uuid}/user_preferences`.